**Q: I'd like to try out my Synthflow phone agent in some kind of simulated run, ideally without leaving my chat assistant. Is there anything for that?**

Yes. Running agent simulations is one of the abilities named in the Synthflow connector's Claude marketplace listing. Synthflow builds and operates AI voice agents that make and take phone calls, and the connector's simulation tools work with two objects, simulation cases and simulation suites. The tools include:

- `create_simulation_case`
- `create_simulation_suite`
- `execute_simulation_suite`
- `delete_simulation_case`
- `delete_simulation_suite`

Cases and suites each have a create tool and a delete tool, and the one that runs a suite is `execute_simulation_suite`. The listing says that destructive actions like deletions are clearly marked and confirmed.